A Model Context Protocol (MCP) server configuration found in a repository, in documentation or on social media can still carry harmful commands, because attackers are able to spread such configurations through those legitimate channels. The danger grows when people get used to running anything labeled an "MCP server" without examining it. Both risks concern one-click installation of local servers, and they appear under the names arbitrary code execution and social engineering in SEP-1024, a proposal created on 2025-07-22.